Taking a tunnel to your private MCP servers out of service starts at `platform.claude.com/workspaces/default/resources/mcp-tunnels`, the Claude Console page for MCP tunnels, which are in research preview on Claude Platform. Set the sidebar's workspace picker to the tunnel's workspace and find the tunnel in the list. Read the row carefully before continuing, since the last step blocks connections immediately and cannot be undone. Then open the menu on that row and choose **Archive**.